**Every tutorial I learned from starts with "step one, generate an API key." That's still mandatory for using Claude, right?**

Not always. Claude Platform has authentication methods that use no key, so first check whether one of those fits. A key is the best fit in two situations: a tool requires one, or your code runs on a server where no identity provider is available.

If you're in one of those situations, make sure you get the right kind. A Developer API key is a secret that you create in the Claude Console and send with each request, and its job is calling Claude. Managing an organization is a different job, and that one takes an Admin API key.